Update User (`POST /v1/organizations/users/{user_id}`), the Claude API endpoint that changes a member's organization role, accepts two values of `role` for Claude Enterprise organizations: `user` and `managed`. The `managed` value carries an extra requirement. Changing a User's role to `managed` needs the `write:rbac_groups` scope in addition to the `write:members` scope. Console and API organizations accept a different set of roles.